At-rest protection for an MCP tunnel on Claude Platform (research preview) means applying the organization's secrets-management practices to private keys and tunnel tokens. Their location depends on the deployment. Helm keeps credentials in Kubernetes Secrets. Docker Compose keeps private keys and certificates in `data/`, with the tunnel token in `data/tunnel-token` under the programmatic flow or in the shell environment under the manual flow.